**Guarding against indirect prompt injection from shared files**

Anyone with edit access to a shared repository file can write instructions into it, and an application that forwards the file passes those instructions to Claude. Because of this risk, known as indirect prompt injection, text that the user wouldn't expect Claude to trust has a single permitted place in a Claude API conversation. A system message is ruled out, as is user message text, and so is `system` when the conversation is new. What remains is the `tool_result` block, used for the initial load of an `AGENTS.md`, `CLAUDE.md`, or stored memory as well as for later versions.